Running the same setup several times feels like wasted money to the developer of a Claude-based bug-triage agent, who would rather start testing cheaper options immediately. Those repeats of the unchanged baseline do two jobs in a cost-reduction search.

First, they set the noise bar. Before round 1, the question "how big must a delta be to be believed?" needs a numeric answer, and it comes from how much repeat runs of the identical configuration vary.

Second, their transcripts supply two measurements: output-token share and turns per task. These feed the round-0 diagnostic of the model×effort walk, the stage of the search that tries combinations of Claude model and effort setting.

So the developer runs the baseline repeatedly, keeps the transcripts, writes down the noise bar, and reads both diagnostic numbers from the same runs.